**Training-knowledge answers as a pitfall of Claude Sonnet 5.5**

Answering from training knowledge means replying with what the model learned in training, without looking anything up. Claude Sonnet 5.5 sometimes does this on chat and knowledge-work tasks even though a web search would catch details that have changed. Typical cases are what is allowed, what is required and what is charged. Teams building research or support products have the most reason to watch for this pitfall, because their answers depend on current details.